**Q: My MCP server is pure Python, so I assumed I wouldn't need Node.js to test it with `mcp dev`. Is that right?**

That assumption doesn't hold for the current inspector. The `mcp dev` command in the Python MCP SDK now starts version 2 of the MCP Inspector, the browser-based tool for debugging MCP servers, and version 2 requires Node.js 22.19 or later. Have a Node.js release that meets that minimum installed, activate your project's Python environment, and then run:

```bash
mcp dev mcp_server.py
```

If you learned from screenshots or a video of version 1, expect some interface differences too. For example, version 2 uses a switch on the server's card where version 1 had a "Connect" button.